People who often can't read code have to trust that a generated app works, and that is why one company tests every new Claude model in a consistent way. The company is Lovable, whose product turns plain-language descriptions into software. Its evaluation, unchanged from the start, tracks the frequency with which the system hits a wall and delivers either a broken app or one that differs from the user's request.